**Timeline of a Zoom Video SDK call in a Next.js App Router page**

The Zoom plugin for Claude includes an App Router example whose video call component is `app/video/page.tsx`. Its companion `app/api/signature/route.ts` generates the session's JWT signature on the server, and `.env.local` stores `ZOOM_SDK_KEY` and `ZOOM_SDK_SECRET`. The component's work happens in this order.

1. **Setup.** A `useEffect` hook creates and initializes the client, using `ZoomVideo` imported from `@zoom/videosdk`.

```tsx
const zmClient = ZoomVideo.createClient();
await zmClient.init('en-US', 'Global', { patchJsMedia: true });
```

2. **The user clicks Join Session.** The page sends the topic and role to `/api/signature` in a POST request and reads `signature` from the reply.

3. **Joining.** The signature goes into the join call, and the media stream is fetched once the join has completed.

```tsx
await client.join(topic, signature, userName);
const mediaStream = client.getMediaStream();
```

4. **The user clicks Start Video.** The stream starts video, the page looks up the current user, and that user's video is attached at `VideoQuality.Video_360P`. The call returns an element, which is appended to a container div.

```tsx
await stream.startVideo();
const currentUser = client.getCurrentUserInfo();
const element = await stream.attachVideo(
  currentUser.userId,
  VideoQuality.Video_360P
);
containerRef.current?.appendChild(element);
```

5. **Cleanup.** The function returned from the setup effect calls `ZoomVideo.destroyClient()`.